A newsroom's research tool is graduating from prototype to daily use. The engineer has tuned how the agent is told to delegate and double-check, and she wonders whether hardening means redesigning all of it.

Her prototype follows Claude Platform's orchestration mode example, a session-level switch for delegating to parallel subagents. Its four patterns move to production unchanged:

* **Mode reminders:** mid-conversation system messages that announce, refresh and end the mode, on models and platforms that support them.
* **Standing consent:** tool description wording that lets the model run workflows without asking while the mode is on.
* **Journaling:** keeping a record of subagent runs.
* **A verification wave:** a second round of subagents that tries to refute the first results.

Only the execution substrate around these gets sturdier. Her effort belongs in an isolated interpreter for orchestration programs, a durable journal store and a session-wide cap on subagents.